**Q: We're comparing AI vendors. Has a Claude customer described picking it through a head-to-head test, and what did they measure?**

A customer quoted on Anthropic's Claude Platform page described that process, calling its decision to choose Claude "entirely data-driven." It tested multiple model providers side by side and cited two measures: case resolution rates and customer satisfaction scores. In the customer's words, "Claude consistently delivered the best results for case resolution rates and customer satisfaction scores." This is the customer's report of its own comparison, and the quotation refers to Claude in general without naming a model version.